`stream.finalMessage()` gives a TypeScript caller the complete `Anthropic.Message` object for a Claude API response that was streamed. The program can process events while they arrive and then await this method to get the whole message, with fields such as `usage` available on it.

```typescript
const stream = client.messages.stream({
  model: "claude-opus-5-6",
  max_tokens: 64000,
  messages: [{ role: "user", content: "Name three rivers in Asia" }],
});

for await (const event of stream) {
  // Process events...
}

const finalMessage = await stream.finalMessage();
console.log(finalMessage.usage.output_tokens);
```